A successful Approve Connector Request call (beta Connectors API, Claude Enterprise only) has several effects. Every member waiting on the directory connector is approved, with the calling Admin API key recorded as `resolved_by` and one new `resolution_id` for the decision. Any Connector Request Block on the connector, which keeps members from asking for it, is removed. In the returned Connector Request, `connector_id` is the ID of the enabled Connector.